**Which Compliance API activity answers a question about a Claude Design project?**

The activity feed at GET `/v1/compliance/activities` accepts an `activity_types[]` filter. The right type for a Claude Design project depends on the question.

| Question | Activity type |
|---|---|
| Who renamed the project or changed its type? | `design_project_updated` |
| Why did the files return to an older state? | `design_project_version_restored` |
| Why is a template gone from the gallery? | `design_project_unpublished` |
| What did the link allow before it changed? | `design_project_sharing_updated` |
| Who read the content? | `design_project_viewed` (retired) |

**Metadata.** `design_project_updated` lists the names of changed fields in `updated_fields`, such as "name", "description", "project_type" or "design_systems". Its `project_type` gives the type after the update ("project", "template" or "design_system") and appears only if the update changed it.

**Rollbacks.** `design_project_version_restored` means the working tree went back to a previously saved version, whose files replaced the current ones. `design_project_id` names the restored project.

**Gallery removal.** `design_project_unpublished` applies to a template or design system that was unpublished and so left its organization's shared gallery.

**Link sharing.** `design_project_sharing_updated` has two optional fields for the earlier state. `previous_link_permission` is what people opening the link could do, and `previous_scope` is who the link was set to work for. The scope is the project's stored setting, which organization-level settings can restrict further, and it may hold the legacy value "public".

**Reads.** `design_project_viewed` named the reader as its actor, but the type is retired and project content reads are no longer recorded. A feed may still hold events for reads made while the type was active, so the filter helps with past reads only.